Mercado Libre, a Claude Code customer, had a near-term goal for 90% of its coding to run autonomously, as stated in Anthropic's case study. That goal included the full pull-request review process. The company also planned to fold its separate backend, frontend and database roles into a single builder role, with agents filling the gaps.